Every Monday, a business intelligence engineer at a logistics company emails department heads to ask who has been using Claude in Excel and Outlook, then types the replies into the company's reporting warehouse by hand. She wants those numbers to arrive automatically alongside everything else she reports on.

The Claude Enterprise Analytics API fits this job. It is how an enterprise pulls usage of Claude for M365, meaning Claude for Excel, PowerPoint, Word, and Outlook, into its own BI or reporting pipeline. The Claude Enterprise Analytics API reference guide at support.claude.com lists the endpoints, request shapes, and aggregation windows she needs to build the feed.

One condition applies: her colleagues must sign in with their Claude accounts directly. If the add-ins connected through a third-party platform such as Amazon Bedrock or an LLM gateway, usage would be tracked in the cloud provider's billing console and the gateway's logging instead.